Where does the issuer URL of a self-hosted Claude Managed Agents deployment belong in Keycloak, and where is it forbidden? It must not serve as the ID of the deployment's client. It belongs on the deployment's identity provider, which also receives the key set in **Validating public key** after **Use JWKS URL** is turned off. The client is then set to allow this provider, which is added as a **JWT Authorization Grant** identity provider.